A freelance web developer wrote a Claude Code mod whose `tool.call` hook adjusts tool input. Working in VS Code with auto mode on, he sees a call denied with `a hook changed this call's input after auto mode reviewed it` and wonders whether to rewrite the mod.

This wording appears in some interactive terminal sessions and VS Code sessions. It is the same denial that elsewhere reads `a hook changed this call's input after the model wrote it`: a hook altered the input once the review was done.

In these sessions, the repeated call carries the first change his mod made. His `tool.call` hook still runs on that repeat, but any further change it makes is dropped. He can leave the mod as it is, unless Claude's reply tells him that auto mode couldn't check the call.